Gareth, a tooling lead at a consultancy, worries that engineers will sidestep his list of approved MCP servers by supplying their own on the command line when they launch Claude Code.

Claude Code's `allowedMcpServers` and `deniedMcpServers` lists cover that route. They filter which configured servers can load, and both also apply to servers a user passes with the `--mcp-config` flag. Adding `--strict-mcp-config` doesn't get around either list.

Gareth should know the exceptions. In-process `type: "sdk"` entries passed with `--mcp-config` aren't filtered. Some servers also skip the allowlist check, including those the organization provides through the `managedMcpServers` managed setting. Users can also broaden the allowlist from their own settings files unless he sets `allowManagedMcpServersOnly: true` together with `allowedMcpServers` in a managed settings source.